During long online lectures, a university's learning technologist gets complaints that students' screens go dark while they listen. The lectures are Zoom meetings embedded in the course platform, and she wants to know which browsers can prevent it.

The feature is Stay Awake, part of the Component View of the Zoom Meeting SDK for Web, and it relies on the browser's WakeLock API. The browser support reference in the Zoom plugin, a partner-built Claude plugin in anthropics/knowledge-work-plugins, lists it for Chrome 116+, Edge 90+ and Safari 16.4+. Its feature matrix marks it unsupported on Firefox, iOS/iPadOS and Android.

She advises students to use one of the three supported desktop browsers at those versions, and her team tests for the API with the reference's snippet:

```javascript
// Check WakeLock support (Stay Awake)
const hasWakeLock = 'wakeLock' in navigator;
```